After clearing his cache and trying a second browser, the solo developer of a birdwatching-log app still gets a page-not-found error at `platform.claude.com/data-controls/compliance`. He calls Claude through the Claude API and wants a history of events in his Claude Console organization.

The feature he is after is the Compliance API. Self-service access covers Claude Enterprise organizations and eligible standalone Claude Console organizations, so not every Console organization qualifies.

Two checks come first when the page is missing or shows no **Compliance API** section:

1. He has the admin role.
2. His organization has no parent organization.

Both are true for him, so the organization might not be eligible for self-service enablement. The next step is to contact the account team or Anthropic support at `support.claude.com`.